**Q: Got paged by the oncall-kit Claude agent for something I think was minor. Where can I see why, and how do I change the bar?**

Look in `paging-log.md`. In Anthropic's oncall-kit, that file records the reasoning for every page or no-page decision the Claude on-call agent makes, along with the exact criteria evaluation. It therefore covers the opposite case too, when you should have been paged and weren't. If you disagree with a decision, ONBOARD.md says to raise it in the channel. Changing the thresholds themselves is done by pull request to `ONCALL.md`, the kit's policy file for thresholds, routing and escalation.